Wen keeps a sticky note of strings to grep for after Claude Code edits her web app: `eval(`, `.innerHTML =` and a few more. She would like to stop running that search by hand.

The security-guidance plugin's per-edit check does this kind of matching whenever Claude writes to a file. Example pattern categories include:

- **Dynamic code execution:** `eval(`, `new Function`, `os.system`, `child_process.exec`
- **Unsafe deserialization:** `pickle`
- **DOM injection:** `dangerouslySetInnerHTML`, `.innerHTML =`, `document.write`
- **Workflow files:** edits under `.github/workflows/`, which can grant repository-level permissions

The workflow category was missing from Wen's note, and it is triggered by the file's location instead of a function call. The warning goes into Claude's context after the edit lands. For anything else on her list, she can add patterns in a `security-patterns.yaml` file.